A fixed thinking budget in Claude Code, sized by `MAX_THINKING_TOKENS`, depends on the model. Opus 4.7 and later, Sonnet 5 and later, Haiku 5.5, and the Fable models can't use that mode, because they always run with adaptive reasoning, in which thinking is optional per step. Opus 4.6 and Sonnet 4.6 can return to the previous fixed budget, and the way to do so is setting the environment variable `CLAUDE_CODE_DISABLE_ADAPTIVE_THINKING` to `1`.